Parsing crashes now and then in a phishing-report intake form. The backend forces Claude's reply into a fixed set of fields, and the developer removed the empty-reply check after arranging for a second model to take over declined requests.

That arrangement is fallback, and it doesn't guarantee a retry here. On Claude Platform, a request that carries a schema, as with structured outputs and strict tool use, can get a classifier refusal with no fallback attempt. The refusal is an HTTP 200 response holding no answer or part of one.

The check has to return, ahead of any parsing. In Python:

```python
if response.stop_reason == "refusal":
    details = response.stop_details
    explanation = details.explanation if details else None
    print(explanation or "This request was declined.")
```

Any partial output gets discarded rather than parsed.